**I can't find `tool_runner` on `client.messages` in the Anthropic Python SDK. Am I looking in the wrong place?**

Yes. The tool runner, which drives Claude's tool-calling loop for you, sits under the `beta` namespace as `client.beta.messages.tool_runner`. Give it a model, `max_tokens`, your tools and the messages, then chain `.until_done()`. What you get back is the final message, and the answer is in its `content` blocks of type `"text"`.

```python
import json

import anthropic
from anthropic import beta_tool

client = anthropic.Anthropic()


@beta_tool
def list_calendar_events(date: str) -> str:
    """List all calendar events on a given date.

    Args:
        date: Date in YYYY-MM-DD format.
    """
    return json.dumps(
        {"events": [{"title": "Existing meeting", "start": "14:00", "end": "15:00"}]}
    )


final_message = client.beta.messages.tool_runner(
    model="claude-opus-5-6",
    max_tokens=1024,
    tools=[list_calendar_events],
    messages=[{"role": "user", "content": "What is on my calendar on March 30, 2026?"}],
).until_done()

for block in final_message.content:
    if block.type == "text":
        print(block.text)
```